# Briefing: Planning Dimensions and Management Load in the org-planning Skill

**Subject.** The org-planning skill ships in the human-resources plugin of the `anthropics/knowledge-work-plugins` repository. A skill is domain knowledge that Claude draws on automatically when relevant.

**How it frames a plan.** Four dimensions organize the work:

1. Headcount: the number of people needed, their roles and the date by which they are needed.
2. Structure: reporting lines, span of control (direct reports per manager) and team boundaries.
3. Sequencing: the most critical hires and the order in which to make them.
4. Budget: headcount cost modeling and trade-offs.

**What it says about the amount of management.** Two of the skill's healthy org benchmarks address this question. For an organization of 500 people, 4-6 management layers is the healthy range, and the skill warns that too many layers lead to slow decisions. The second measure is the IC-to-manager ratio, which compares individual contributors (ICs) with managers. A ratio between 6:1 and 10:1 counts as healthy, while anything below 4:1 signals a top-heavy organization. As an illustration, 30 ICs under 10 managers gives 3:1, which is below that threshold, and 80 ICs under 10 managers gives a healthy 8:1.

**How to get it.** Installing the plugin takes two commands, run in this order:

```bash
claude plugin marketplace add anthropics/knowledge-work-plugins
claude plugin install human-resources@knowledge-work-plugins
```